`client.messages.stream()` inside `while True:` forms the backbone of the manual streaming tool loop for the Claude API in Python. Every pass opens a stream, iterates its events, reads the accumulated message with `get_final_message()`, and branches on `response.stop_reason`. After a tool turn, the assistant content is appended to `messages` first and the list of `tool_result` blocks second. The pattern is meant only for code that needs per-token streaming with tools and does not use the tool runner.

```python
while True:
    with client.messages.stream(
        model="claude-opus-5-6",
        max_tokens=64000,
        tools=tools,
        messages=messages,
    ) as stream:
        for event in stream:
            ...  # display events
        response = stream.get_final_message()

    # branch on response.stop_reason, validate inputs, build tool_results
    messages.append({"role": "assistant", "content": response.content})
    messages.append({"role": "user", "content": tool_results})
```